**Fixing tearing in Zoom video on Windows**

Tearing or artifacts in the picture of an app built on the Zoom Video SDK for Windows point to the rendering approach, according to the Zoom plugin's `video-sdk/windows` skill in anthropics/knowledge-work-plugins. The skill attributes these symptoms to rendering through the Raw Data Pipe and recommends changing approach. The alternative attaches a user's video canvas to a window handle:

```cpp
user1->GetVideoCanvas()->subscribeWithView(user1Window, ...);
```

That alternative is the Canvas API.